**Q: I already have a Clear Street Studio login, so I should be able to add the connector to Claude and get going, right?**

A login alone isn't enough. The Clear Street Studio connector for Claude requires a Clear Street Studio login that has AI connector access enabled. To get that access turned on, contact your Clear Street representative. If it is already enabled for your login, you meet the stated requirement. You then sign in with that same existing login, and according to the connector's marketplace listing, Claude sees only the accounts and data your Studio permissions allow.